**Why the new cap is not biting yet**

Hana, an on-call engineer, noticed a batch job flooding requests from one workspace. She lowered that workspace's cap through the API, received a 200 response, and five minutes later saw traffic continuing at the same pace. She was about to send the request again.

The delay is expected. Changes made with Set Workspace Rate Limits, the Claude API endpoint `POST /v1/organizations/workspaces/{workspace_id}/rate_limits/{rate_limit_id}` in the beta organization API, take effect within about an hour. The response shows the group's entry with her request applied, but enforcement can lag behind it. For a planned event such as a load test, Hana should set or clear the override about an hour ahead. During an incident, she cannot count on the new value to slow traffic immediately.